**Q: New to this. When the agent's container finishes, do the session's files get wiped?**

A: That depends on the session's state. `cma-dispatcher` (anthropics/anthropic-cli) watches the `worker` container in each sandbox pod. When the worker exits after the handoff, seen as either a restart or a terminated state, the dispatcher asks the CMA API about the session.

If the session is ended or gone, the claim is deleted together with its Sandbox, pod and volume. Otherwise the claim is stamped `anthropic.com/last-active` and the Sandbox is suspended, which deletes the pod and keeps the volume. One exception applies on the direct path (`-claim-mode direct`): with `-workspace-claim-size` set to `0`, `/workspace` is an emptyDir, which a suspend discards.